Communication style in Claude's latest models has shifted from previous models along three lines. Directness: progress reports rest on facts rather than self-congratulation. Tone: the wording is slightly more fluent and colloquial and less machine-like. Length: detailed summaries might be left out for efficiency unless the prompt asks for them. These are general defaults. Claude Opus 5, for instance, can produce long user-facing responses, so check the guide for your specific model.